The `$TERMINAL` environment variable controls which terminal emulator a Claude Code `claude-cli://` deep link opens on Linux. Claude Code's link handler honors `$TERMINAL` first, then `x-terminal-emulator`, then a list of common emulators. If a deep link starts Claude Code in the wrong terminal, set `$TERMINAL` to the command name of the emulator you want to use.